`stop_reason: "tool_use"` tells a Claude API application that Claude wants to call a tool. The expected response is to execute that tool and continue. A second value of the same field, `pause_turn`, appears in agentic flows and means that the model paused and can be resumed. The `stop_reason` field is the part of a Messages response that explains why generation stopped, and a TypeScript loop can branch on it:

```typescript
if (response.stop_reason === "tool_use") {
  // execute the tool, then continue
} else if (response.stop_reason === "pause_turn") {
  // resume the paused turn
}
```